**What does "plain English" look like in a legal-clinic client update? An example would help.**

The `status` skill in the legal-clinic plugin, part of Anthropic's anthropics/claude-for-legal repository, gives a direct contrast in the "What's happened" part of its client letter template. It prefers "We filed your answer with the court on [date]" over "The responsive pleading was submitted." The preferred sentence says who acted, what was filed, where and when. The rejected one is passive and leans on the term "responsive pleading," the kind of jargon that the skill tells Claude to keep out of client-facing updates.